**Q:** Default model on Cody's free plan, per Anthropic's Sourcegraph case study?

**A:** Claude 3 Sonnet. Anthropic's case study on Sourcegraph says it served as the default large language model for the free version of Cody, Sourcegraph's AI coding assistant. The case study credited Claude 3 Sonnet with improved coding abilities and with two times the speed of Anthropic's previous model, Claude 2.1. That speed gain showed up in Cody's chat and command responses, which Claude 3 Sonnet delivered at twice the speed of its predecessor. The headline figure in the case study put it as a "2x speed" improvement over the previous model.